Access to just one model in a model group is enough for that group to count as applying to a Claude workspace. An audit that needs every applicable group with an organization-level value, including groups the workspace has never overridden, can get one `data` entry for each of them from the Rate Limits API in the Admin API. The switch is `include_inherited=true` on `/v1/organizations/workspaces/{workspace_id}/rate_limits`. Without it, groups that have no workspace override are left out of the response.